**Questions and Answers: Literature and Trial Search with Arca FDA, Trials & PubMed**

*Where is this plugin found?*
It has a page in the Claude marketplace, claude.com/marketplace/plugins/arca-life-sciences. The description there calls it Arca Life Sciences as well.

*What does it offer in general?*
According to its listing, it supplies free biomedical research and regulatory intelligence. Scientific literature is one part of that, next to device approvals, drug labels, warning letters and FDA guidance, and results cite their original sources.

*Which literature databases does it search?*
It searches two, PubMed and Europe PMC. The biomedical literature it covers includes scientific and research papers, systematic reviews, meta-analyses and open access papers, and it covers citation counts too.

*Can it find clinical trials?*
Yes. Clinical trials come from ClinicalTrials.gov, and the coverage includes phase 3 trials and clinical evidence.

*Is there any public health data?*
Public health research through the plugin includes CDC data.

*What tools does it add?*
The plugin lists four tools by name: `search_papers`, `search_medical`, `list_datasets` and `fetch_source_record`.

*Does a researcher need credentials or a budget?*
Neither is needed. Arca Life Sciences is free to use and works without an Arca account and without an API key. The records that it searches are public ones, drawn from regulatory, clinical and scientific sources.